**Is the `id_token` from signing in with Claude an opaque blob, or is there structure inside? Curious what the bookkeeping fields are.**

It's a signed JWT, and your app must validate it before using any of its claims. These claims describe the token itself:

- `iss` is `https://identity.anthropic.com/users`.
- `aud` is your app's client ID.
- `iat` is the issue time and `exp` is the expiry time, 10 minutes after issue.
- `nbf` is the time before which the token isn't valid.
- `jti` is a unique ID for the token.

An ID token from a refresh has fewer claims than one from a sign-in: `nonce`, `auth_time`, `email_verified`, and `amr` are left out. Signing in with Claude is a Beta Service, so its behavior can change during the beta.